Making sure that underrepresented communities across Australia appear in future genomic resources is the aim of one partnership described by Professor Daniel MacArthur in Anthropic's customer Q&A on the Garvan Institute. Better diagnosis of genetic disorders is another strong priority he named. Both belong to a centre concerned with how genomics can improve medicine and be applied equitably across populations: the Centre for Population Genomics, established as a joint initiative of Garvan and the Murdoch Children's Research Institute.